The Claude API's memory tool ships without hosted storage. It is a client-side tool, meaning Anthropic defines it and the developer's harness (the application code that handles Claude's tool calls) executes it. Claude reads and writes files under a `/memories` directory, and the developer implements the storage backend that holds those files. Pick this tool when Claude has to save context in one session and find it again in a later one.